**OpenID Connect single sign-on in brief**

Single sign-on lets a self-hosted Claude Managed Agents server trust tokens issued by your OpenID Connect identity provider. Roles are assigned according to group. Enabling the feature doesn't retire the server API key, which continues to work alongside the identity provider's tokens. Single sign-on is optional, and it's among the features that exist only on a self-hosted server, so the hosted service doesn't provide it.